A graduate student keeps mistyping the argument when he switches models in Claude Code, and he is never sure whether pressing Enter will run his own text or one of the rows listed below it.

Claude Code 2.1.335 addressed both points. It added Tab completion for the arguments of six slash commands: `/model`, `/effort`, `/mcp`, `/advisor`, `/tui` and `/color`. He can begin typing an argument and press Tab to complete it.

The Enter rule is also defined. In those six commands, and in the `/plugin` and `/config` menus, Enter runs exactly what he typed, unless he has moved to a row with the arrow keys. To pick something from the list, he arrows to it first. To run his own text, he leaves the arrow keys alone and presses Enter.